# True or false: handling responses and results with Claude async tools

These statements concern a Python loop for async tools on the Claude Messages API, in which a slow call may receive a `"status": "running"` result now and a final `tool_result` later.

**"Every response belongs in `messages`."** False, in two cases. When `stop_reason` is something other than `tool_use` or `end_turn`, Anthropic's example prints the text, ends the loop and stores nothing, since `max_tokens`, for example, can cut a tool call short. An empty response is also omitted.

**"`end_turn` means the job is done."** False. A response with no `tool_use` blocks sends the loop to wait for late results. A response with calls gets them answered.

**"After an empty response, the last `user` message gets rewritten."** True:

```python
if last_results:
    messages.pop()
for result in results:
    last_results[result["tool_use_id"]] = result
messages.append({"role": "user", "content": list(last_results.values())})
```

`last_results` holds that message's results by id and is cleared when a response is stored. A newer result overwrites the older one, which is right for a final result after a first running one. Progress updates follow different rules.

**"Every first result says `running`."** False. Only a slow tool with work started in the background does. A quick tool returns an ordinary final result, and a missing input, unknown tool name or tool exception yields `"status": "failed"`.

**"A risky slow tool can be checked once it's running."** False. Verify its approval and values against your own records before starting the work.

**"Test output can be passed along unchanged."** False. It is untrusted text. Prefix its origin, as in "Output of the tests of api:", and apply `output.replace("<", "&lt;").replace(">", "&gt;")`, including in errors that quote it. The label can also help Claude tell calls apart.